**Managing Claude Tag from the Anthropic Go SDK**

*We're a Claude Enterprise org and I'd like to script Claude Tag settings in Go, mainly setting a Bundle's instructions. What version do I need?*

For Bundle instructions you need version 2.10.0 of the Anthropic Go SDK, released 2026-11-16. It added Update Bundle, the method that sets a Claude Tag Bundle's instructions, and it started returning `instructions` on the Bundle object.

The Claude Tag endpoints themselves, which are for Claude Enterprise organizations, first appeared in 2.3.0 on 2026-10-23. Between those two, 2.9.0 (2026-11-10) added `reply_mode` to Claude Tag Slack channel settings and brought Claude Tag metrics into the analytics summaries and users reports.